To confirm that a new user really has access to the phone number they gave at sign-up, Claude sends a text message to that number. The message contains six digits, and the user enters them on the verification screen. Those six digits are the verification code used in Claude account phone verification.